**Referring to a resource in an MCP completion request**

A Model Context Protocol (MCP) client on version 2026-07-28 can aim a `completion/complete` request at a resource or resource template definition instead of a prompt. It sets `ref` to an object with the `type` value `"ref/resource"` and a `uri` string, and neither field may be left out. The string can be a plain URI or a URI template.

```json
{
  "type": "ref/resource",
  "uri": "file:///example.txt"
}
```

This object's type in the schema is `ResourceTemplateReference`.